Vital Care Finder, the Claude marketplace plugin for finding US doctors, has two limits stated in its listing: it does not book appointments, and it does not guarantee insurance coverage. The listing's instruction to users reads: "Confirm availability, network status, and benefits with the provider and insurer." An insurance match shown in the plugin's results is therefore not a promise that a visit will be covered.